**Our team mostly wants to find IDC reports and read them in full, so I'm curious what the IDC Quanta connector gives Claude for looking up and fetching documents. What are those tools called?**

The IDC Quanta connector has five search and document tools, as shown on its listing in the Claude marketplace. Four use the `search` prefix:

- `search_get_full_document`
- `search_lookup_entities`
- `search_search_data_products`
- `search_search_documents`

The fifth, `document-download_search_download_document`, is the only tool with the `document-download` prefix. These five are part of a set of 24 tools through which IDC Quanta connects Claude to IDC's research library. As with the rest of the connector, retrieval is limited to IDC content that the user is entitled to.